`model` and `stream: true` are the body fields from which the SDK builds the request URL on Amazon Bedrock `bedrock-runtime`, with `stream: true` mattering only when you stream. This affects anyone on an earlier SDK version who adds `user_profile_id`, the field that attributes a request to an end customer, to the body by hand. Add that one field and leave the rest of the body as it is.